**Our service has been calling Claude through Amazon Bedrock's `bedrock-mantle` endpoint for a while. Can we stay on it when we move to Claude Opus 5.6?**

That depends on whether `bedrock-mantle` lists Claude Opus 5.6 among its supported models, so check that list first. If the model is missing, send your requests to `bedrock-runtime` instead. That endpoint serves the `InvokeModel` and `Converse` APIs, and its ID for Claude Opus 5.6 is `global.anthropic.claude-opus-5-6`.

Don't switch endpoints blindly. Make an inventory of the features your service relies on and confirm that each is supported where you are heading. Token counting is one example of a feature to verify before you repoint traffic from `bedrock-mantle` to `bedrock-runtime`.